"I have not seen any information on [topic] in this investigation log ([N] entries reviewed)" is the statement Claude is told to give when an investigation log contains nothing relevant to the question asked. The statement is to be explicit, and an offer to flag the matter as a gap goes with it. Both steps come from the third instruction of `investigation-query`, a skill in the Employment Counsel Plugin (`employment-legal`) of Anthropic's claude-for-legal repository.